The QuickDesign skill argues that tight duration picking on Seedance 2.0 saves real credit. Tight picking means requesting the shortest whole-second length that fits a segment's script and not rounding up. Because the skill puts the cost at about 40 credits per second for 1080p reference-to-video, choosing 11s in place of 15s saves 160 credits per segment. It also calculates that an ad made of 3 segments averaging 12s, against rounding each to 15s, saves about 360 credits per video.